On her second day as an intern at a logistics company, a student is asked to find out how the phone-agent platform is set up and what it can do. Nobody has given her a login yet.

The company uses Synthflow, an AI voice-agent platform, and the Synthflow plugin for Claude has a component that suits her position. Its docs-search connector lets Claude look up Synthflow setup and features without signing in. She can ask Claude how something in Synthflow is set up, or what a feature does, and Claude can search the documentation for it. The connector ships with the plugin alongside two skills: call-review, which audits an agent's recent calls, and prompt-review, which checks a voice-agent prompt before deployment.